**Q: New to `ant` here. Does it have flags for controlling colored output, and what version would I need?**

You need version 2.16.0 or later. Anthropic CLI (`ant`) 2.16.0, released on 2026-12-03, added two flags for this, `--color` and `--no-color`. If you are on a build older than 2.16.0, upgrade before adding them to your commands.

The same release brought an API addition that is unrelated to color: the beta analytics list of projects in the new projects experience. That list was added as a beta feature.